**Better science with less administrative drag as the aim of AI training**

Helping people deliver better science while carrying less administrative drag is the purpose that AI training should serve in a life sciences organization, in Anthropic's view. Seen that way, training is an investment in staff and not a set of compliance modules. Anthropic makes this recommendation in its Enterprise AI Transformation Guide for Life Sciences, under the step titled "Scale impact."